**Q: Need an example Anthropic federation issuer for Azure managed identities. v2.0 Entra tokens.**

Use these values when you register the issuer for Workload Identity Federation with the Claude API, replacing `<TENANT_ID>` with your Microsoft Entra tenant ID:

```json
{
  "name": "azure-prod-tenant",
  "issuer_url": "https://login.microsoftonline.com/<TENANT_ID>/v2.0",
  "jwks": { "type": "discovery" },
  "max_jwt_lifetime_seconds": 86400
}
```

The `issuer_url` is the tenant-specific v2.0 URL and has to equal the token's `iss` claim. Discovery mode works because Entra publishes an OpenID Connect discovery document at that URL. The `max_jwt_lifetime_seconds` value of `86400` lets the issuer accept managed identity tokens, which Azure issues with up to 24 hours between the `iat` and `exp` claims. Register one such record per tenant.